# Scenario: a Claude agent's sessions grow from short to long

A team runs a dependency-upgrade agent on Claude Opus 5.5 through the Claude API. Its needs for context lifecycle management, meaning the removal of history that no longer matters, change as the job grows.

**Stage one: a handful of packages per session.** An engineer proposes context editing, which clears stale tool results. The team declines. In Anthropic's issue-triage measurements, made on an earlier model without preserved thinking, the lifecycle levers saved little or nothing on the 20-issue run, and context editing raised that run's cost by 73%.

**Stage two: whole repositories per session.** History is now large enough to matter. The same measurements give three figures for the long run:

| Lever | Effect on cost |
| --- | --- |
| Client-side prune of old search results | 39% lower |
| Compaction | 32% lower |
| Context editing | no change |

**Stage three: choosing.** The prune has the best number, but it was measured on a different kind of model. Claude Opus 5.5 has preserved thinking, under which an application's edit to an earlier tool result invalidates the thinking blocks after it and can produce a 400 error. The team picks server-side compaction, which condenses history into a summary and is not counted as rewriting a tool result. They also test the turns kept after the summary, since those have their own rules for returning or removing thinking and can still fail a request.

**If context editing is added later.** The server-side form is likewise not counted as a rewrite. Every clear triggers a cache write, so the team would configure a few large clears rather than many small ones.